**I'm passing a real response `id` as `previous_message_id`, and the Claude API still says `previous_message_not_found`. What do I check?**

Look at the earlier request, since there are three typical causes. First, it may have left out the `diagnostics` object; cache diagnostics needs that object on every request, beginning with `previous_message_id: null` on the first. Second, it may have run in another workspace than the current request. Third, it may be too old. In each case the result means that the server made no comparison between the two requests, so it says nothing about where your prompt cache broke. Cache diagnostics is also limited to the platforms that offer it. Where it can't compare, logging consecutive payloads and diffing them still works.